# Lab exercise: start, build and verify a TypeScript MCP server in both protocol eras

This exercise takes an MCP weather server written with the TypeScript MCP SDK from finished tool code to a verified build. It assumes a function `buildServer()` that creates an `McpServer`, registers `get_alerts` and `get_forecast`, and returns it.

**Step 1: serve it over stdio.** End the program with these lines:

```typescript
serveStdio(buildServer, {
  onerror: (error) => {
    console.error("Weather MCP Server error:", error);
  },
});
console.error("Weather MCP Server running on stdio");
```

Confirm that `new McpServer(...)` sits inside `buildServer()`, so that each call yields its own instance. `serveStdio` calls the function whenever an instance is needed. One such call serves a `server/discover` probe, and that instance is discarded when the client falls back to `initialize`.

**Step 2: build it.** Run `npm run build`. The file that gets launched with `node` is the build output, `build/index.js`, so the server cannot connect until this step is done.

**Step 3: list the tools twice.** The MCP Inspector CLI can act as either generation of client, which it calls a protocol era: `modern` for revision 2026-07-28, and `legacy`, its default, for the 2025-era handshake alone.

```bash
npx @modelcontextprotocol/inspector --cli node build/index.js --protocol-era modern --method tools/list
npx @modelcontextprotocol/inspector --cli node build/index.js --protocol-era legacy --method tools/list
```

**Expected result.** Each run lists `get_alerts` and `get_forecast`. The same `build/index.js` answers both because `serveStdio` settles the protocol revision client by client, accepting 2026-07-28 clients and those that still start with `initialize`.